Proxies and URLs are two of the indirect routes examined at the start of a preserved-thinking migration. A proxy can alter what an integration sends to the Claude API, and the bytes of a URL can change between requests. Either can touch the content that the check compares with a replayed `thinking` block: earlier turns, the system prompt or the tool list. A harness on a preserved-thinking model such as Claude Mythos 5.2 counts as editing its conversation if a change arrives by one of these routes.